The "X" icon in dictation, the feature for speaking prompts in Claude for iOS and Android, cancels a dictated prompt without sending it. It is the alternative to the arrow icon, which sends the prompt to Claude. After speaking, the user taps one or the other: the arrow to send, or "X" to cancel.